Persistent tools, in the terminology of Model Context Protocol (MCP) proposal SEP-2322 (Multi Round-Trip Requests, created 2026-02-03), are MCP tools that accumulate state on the server side. The server may generate a large amount of state before requesting more information from the client and need to pick that state up to continue afterward. It may also need to keep processing in the background while it waits, which requires server-side state to track that work. Examples are accessing an agent, or spinning up a VM that needs user interaction to manipulate it.